A product owner and an AI agent need something that both can read and act on, and a single .md file meets that need. For this reason, the early stages of the software development lifecycle (SDLC) mostly hand over .md files through version control. Once the Build stage is reached, what gets committed changes to code and its records. This split between early and later artifacts is part of Anthropic's "The AI-native SDLC playbook", dated August 21, 2026.